# Exercise: route three requests about Claude in Microsoft Foundry

For each request about Claude calls through Microsoft Foundry, decide who receives it and what the sender should know first.

**Request 1: "Please enable Legacy ZDR for our Azure subscription."**

*Answer:* Either the Anthropic account team or the Microsoft seller can take it, and the same two contacts answer questions about a subscription's retention settings. Legacy zero data retention (Legacy ZDR) is open to eligible customers under both hosting options, Hosted on Azure and Hosted on Anthropic. Asking does not turn it on. It needs Anthropic's approval and remains off until Anthropic enables it for that subscription.

**Request 2: "Our subscription has Legacy ZDR. May we use Covered Models with zero data retention?"**

*Answer:* This question belongs to the Anthropic account team. Covered Models carry a 30-day data retention requirement unless the customer qualifies for zero data retention, and Legacy ZDR on the subscription does not remove the need to ask. A customer who uses these models on Foundry with 30-day retention follows "Data retention practices for Covered Models" at https://support.claude.com/en/articles/15425996-data-retention-practices-for-covered-models, not the Claude Console steps.

**Request 3: "Please enable the HIPAA configuration."**

*Answer:* Send it through the Anthropic account team. The configuration, enabled on the Azure subscription, is one requirement of HIPAA readiness, the arrangement for organizations that handle protected health information. A Business Associate Agreement (BAA) with Anthropic is another. Deployments hosted on Azure need a BAA with Microsoft as well.